A managed-services consultant sets up Zoom Phone for regional offices by copying an existing role, adding targets to it, and later removing targets or whole roles that are no longer used. He expects four endpoints to need four permissions.

The Zoom plugin's granular OAuth scopes reference, in Anthropic's knowledge-work-plugins repository, shows only two. The write scope `phone:write:role` is listed for both Duplicate a phone role and Add phone role targets. The delete scope `phone:delete:role` is listed for both Delete a phone role and Delete phone role targets. So the scope his tool requests for removing targets is the same one listed for deleting the role itself. Each scope ends in `:admin` or `:master`:

```
phone:write:role:admin
phone:write:role:master
phone:delete:role:admin
phone:delete:role:master
```